**Why isn't Managed Agents covered by ZDR?**

*I noticed Claude Managed Agents is marked as not eligible for zero data retention. What's the reason, and is there any exception?*

The reason is statefulness. A session in Claude Managed Agents (beta) is a stateful resource, and its transcript stays on Anthropic's servers until you delete that session. The feature is therefore not eligible for zero data retention (ZDR). One exception exists: self-hosted Managed Agents under Legacy ZDR.

Three things limit the stored session history:

- the API keys for the workspace,
- the Developer and Admin roles in the Claude Console,
- deleting the session.

The history is held outside the sandbox by design, and finishing a task does not remove it. Deletion is a step you take.